Entries in `autoMode.environment` are prose. Claude Code's auto mode classifier reads each one as a natural-language rule, so they are neither regex nor tool patterns. Write them as you would describe your infrastructure to a new engineer, for example:

```json
{
  "autoMode": {
    "environment": [
      "$defaults",
      "Key internal services: Jenkins at ci.example.com, Artifactory at artifacts.example.com"
    ]
  }
}
```

The `"$defaults"` string keeps the default entries next to the custom one.